Resource reconciliation in Claude Managed Agents is a check performed before the first session is created. It compares the task against what the session will actually have, on three points. Each action in the task must map to a configured tool or MCP server. Each MCP server must have a credential in a vault, the resource that stores secrets for sessions. Each file or host the task mentions must be mounted or reachable. Skipping the check leaves any missing tool, credential, data mount or context to surface mid-run, where the session flails and gives up.